**The tool runner**

The tool runner on Claude Platform runs the tool loop for you. A tool loop is the cycle an agent repeats to answer a question with tools: send a request to the Claude API, run the tool calls in the response, return their results, and send again until Claude stops asking for tools. Using the tool runner is an alternative to coding that cycle by hand around `client.messages.create` in the Python SDK.